"Summary-first" is the default that the `/pre-meeting` skill in Anthropic's Claude for Financial Advisors plugin sets for meeting notes. Rather than dumping every AI result for every meeting from a meeting-intelligence tool such as Zocks, Claude is told to pull summaries for the last 1-2 meetings. A full extraction fan-out across more meetings counts as a deeper, slower pass, and Claude is to ask the advisor before spending the extra latency on it.